**Q: TypeScript shop here. Any helper in the Claude SDK for desktop control, or is it raw JSON all the way down?**

There is a helper, and it is the recommended place to begin. The Python and TypeScript SDKs for the Claude API both include a computer toolset class for computer use, the feature that lets Claude operate a desktop through screenshots, mouse and keyboard. The class handles two chores: it parses each action Claude requests, and it builds the result for that action.

Note the status difference. The SDK class is in beta, whereas the underlying API toolset, `computer_toolset_20260801`, is generally available and takes no beta header. The class also doesn't change who runs the desktop: computer use is client-side, so your application still provides the sandboxed environment and executes the actions.